A marketing lead at a small online bookshop runs her customer messaging in Customer.io and already uses Claude for planning her week. She is tired of treating the two as separate worlds and wants to know whether there is an official way to link them.

The Claude marketplace lists a plugin for this, named Customer.io, at claude.com/marketplace/plugins/customer-io. It connects Claude to Customer.io through the official MCP connector, which is the piece that links the two services. The listing's own wording is "Connect Claude to Customer.io with the official MCP connector."

The word "official" settles her question. Her starting point is the Customer.io page in the Claude marketplace, which also describes the work the connection covers, such as building and analyzing segments in Journeys and drafting Design Studio emails.